Claude Sonnet 5.5, with no advisor model, scored 77.8% on Anthropic's internal agentic-coding benchmark of 370 repository tasks. It ran at `high`, its default effort, one attempt per task, and cost $0.33 USD per attempt. Claude Opus 5.5 at its own default, `medium`, scored about 9 points higher, and Claude Sonnet 5.5 cost about two fifths as much.